Kwame works with two terminal windows side by side. In the left one a Claude Code session has been running for an hour. In the right one he installs a plugin from the shell, and out of habit he returns to the left window to type `/reload-plugins`.

That extra step became unnecessary with Claude Code 2.1.337, released December 4, 2026. The release improved plugin loading so that a session that is already open can load newly installed plugins without `/reload-plugins` in two cases. The first is Kwame's: the plugin was installed by `claude plugin install` in another terminal. The second is a plugin installed by a SessionStart hook, which is a hook that runs as a session starts.

To confirm that his installation includes the improvement, he checks the version:

```bash
claude --version
```